**Measure the cost of lost thinking before changing compaction**

Finding that client-side compaction invalidates thinking blocks on Sonnet 5.5 or another Claude model with preserved thinking does not by itself mean the compaction code must be replaced. The question is whether conversations that lost reasoning score worse or use more tokens. To answer it, run the eval on the unchanged harness with `drop_block` enabled in the runner's configuration only; production code must not carry it. Record the decision. If the team then tries on-demand compaction through the `compact-2026-09-04` beta, it measures that append-only scheme identically and compares it with the first run.